A backend developer at a software company opens Claude Desktop on her Windows laptop one Monday and finds two things changed. Her WSL sessions no longer work, and the Release channel setting has vanished. IT had only meant to stop Claude-built apps from touching files.

The cause is the device policy (MDM) key that IT added for artifacts installed as apps, a beta feature. Setting any of these keys marks the computer as managed, whether the key turns off installed apps, app permissions and full access, or full access alone. Among other changes, a managed computer hides the Release channel setting in Claude Desktop and turns off some features, such as WSL sessions, unless the admin allows them.

She asks IT to allow WSL sessions for managed computers. Administrators planning to set one of these keys on macOS or Windows should expect the managed state to come with it.